**For my Claude Managed Agents outcome, I planned to write one paragraph describing the overall quality I want and let the grader form a general impression. Fine?**

That works against how grading happens. Outcomes (beta) require a rubric, which is a markdown document describing scoring criterion by criterion. The grader, the evaluator that checks the agent's artifact, scores every criterion independently of the others. Break your paragraph into separate statements that can each be checked.

"The CSV contains a price column with numeric values" is a good criterion, since it is explicit and gradeable. "The data looks good" is a poor one, because vague criteria produce noisy evaluations. Dropping the rubric altogether isn't possible either, as it is mandatory for every outcome.